Priya runs a small lab that studies inflammation. Whenever she wants to know which molecules act on a protein, she opens a public chemistry database in another tab, copies rows into a spreadsheet, and pastes them into her chat with Claude. She would like Claude to look the data up itself.

The ChEMBL connector for Claude fits this need. It gives Claude access to EMBL-EBI's ChEMBL database, a manually curated repository of bioactive molecules with drug-like properties, their biological targets, and quantitative activity measurements, and it is meant to speed up drug discovery. The integration relies on Claude's ability to use remote connectors. As an individual user, Priya goes to Settings > Connectors, finds "ChEMBL", and clicks "Connect". She can then ask Claude about compounds and targets directly.